Claude artifacts installed as desktop apps aren't covered by zero data retention. Anthropic gave this warning in the Claude changelog entry of November 24, 2026, which announced the beta feature for Claude Desktop on Mac and Windows. An installed app is an artifact that a user has given its own icon and window by selecting "Install as app" in the artifact's menu.